Marcus, an account executive, has been handed a new territory with a quarter to build pipeline. He needs to know which companies to approach, who inside them might buy or advocate for his product, how to reach those people, and what their technical communities are saying. The Onfire connector for Claude covers each of those jobs. It lets him run AI prospecting to rank buyers and champions, a champion being an insider who backs the purchase. It enriches contacts with what Onfire describes as verified emails and phones. It builds account research briefs and sources accounts in his territory. It also analyzes community sentiment and intent. Marcus adds Onfire through its Claude marketplace listing, where the connector brings Onfire's revenue intelligence into Claude.